Suppose one of your end customers leaves your product, and their Claude API requests have been carrying a `uprof_` ID. Take that ID off their requests before doing anything to the record behind it. Only after you have stopped sending the ID do you remove the record, which Claude Platform calls a user profile, using `DELETE /v1/user_profiles/{id}`.